Volunteers at a community library paste the text of a book's title page into a cataloging tool. The tool asks the Claude API for JSON, strips any friendly opening sentence with a regular expression, and retries when parsing fails.

Structured outputs replace that workaround. The feature enforces an output shape on the Claude API: the developer supplies a schema, here with title, author and publisher. It is the lever to use where a free-text answer would come with a preamble or need parsing. Output tokens are written one at a time, so a preamble that is never written comes off the wait.

A new or changed schema pays a one-time wait while it compiles, and the compiled schema stays cached only for a while after its last use, so keep one stable schema. Check on the eval, the tool's quality test set, that the shape leaves out nothing catalogers need.